**Q: I run meta-analyses. If a trial's protocol follows Anthropic's clinical-trial-protocol skill, can I get participant-level data, and what would I need to do?**

Possibly. The skill's data sharing policy says deidentified individual participant data (IPD) may be available to qualified researchers upon reasonable request. Access comes after the primary manuscript is published, typically 6-12 months after publication, and the policy leaves a placeholder for an embargo period of "[X] months" after publication.

The stated purposes are meta-analyses and secondary analyses. Your request goes to the sponsor, it must specify a research question, and a data use agreement is required. The data shared is deidentified and at the participant level. The skill is published in the anthropics/healthcare GitHub repository, and this policy is part of Section 10.11 of its preliminary protocols.